**How to put a bare file ID into a Claude Messages API request**

Suppose a teammate hands over `file_011CNha8iCJcU1wXNR6q4V8w`, says that it is stored in the Claude Files API, and asks for a summary, without mentioning what kind of file it is. These steps use the Python SDK at 0.124.0 or later, with no beta header. They do not apply on Amazon Bedrock or Google Vertex AI, where the Files API is unavailable.

**1. Find out what the ID points to.** `retrieve_metadata` takes the ID and returns an object with the name and MIME type.

```python
import anthropic

client = anthropic.Anthropic()
file_id = "file_011CNha8iCJcU1wXNR6q4V8w"

file_info = client.files.retrieve_metadata(file_id)
print(file_info.filename, file_info.mime_type)
```

**2. Choose the content block type.** A content block is one typed item in a message's `content` list. A PDF travels in a `"document"` block and a PNG in an `"image"` block. The `source` object, `{"type": "file", "file_id": file_id}`, is identical for both.

**3. Send the request.** If the lookup shows a PDF, the block needs nothing beyond `type` and `source`.

```python
response = client.messages.create(
    model="claude-opus-5-6",
    max_tokens=16000,
    messages=[{
        "role": "user",
        "content": [
            {"type": "text", "text": "Summarize this file."},
            {"type": "document", "source": {"type": "file", "file_id": file_id}},
        ],
    }],
)
```

Two optional fields can join a document block: `"title"` with a string, and `"citations": {"enabled": True}` to enable citations.

**4. Extract the reply.** The response's `content` is also a list of typed blocks, so filter on the type:

```python
text = next((b.text for b in response.content if b.type == "text"), "")
```

The variable holds the first text block's text, or an empty string when no text block came back.